Last write wins is the rule in the Claude Tag API (beta, Claude Enterprise organizations only) when two callers change the same setting, or the same Bundle's instructions, one after the other. Requests accept no precondition, so if another caller made a change between your read and your write, your write replaces it. Timing alters the outcome: when the competing change lands while your request is still running, your request can fail with a `409` conflict error.